**Waiting for a person's approval without blocking**

Asking someone at a terminal to approve a tool call is blocking work, and so is a synchronous test run inside a tool. With the Python SDK's async session tool runner for Claude Managed Agents, a beta helper that executes allowed custom tool calls, neither `approve()` (your decision function) nor an async tool may block. Such calls get wrapped in `asyncio.to_thread`.

```python
import asyncio

async def approve(event) -> bool:
    answer = await asyncio.to_thread(input, "Allow this call? [y/n] ")
    return answer == "y"
```